The legacy Zoom Phone Call Logs API (v1) has a full deprecation date of April 2026, according to the Zoom Phone deprecation notes in the Zoom plugin, a partner-built Claude plugin in anthropics/knowledge-work-plugins. The same notes, which extract their timeline from the docs, give the legacy Call Log webhooks (v1) a separate full deprecation date one month later, in May 2026.